`/code-review`, the command in Anthropic's code-review plugin (anthropics/claude-plugins-official), launches 4 agents in parallel at step 4 to review a pull request independently. Agents 1 and 2 are sonnet agents that audit compliance with CLAUDE.md, the repository's guideline files. Agents 3 and 4 are Opus bug agents. All of them are told the PR title and description, and each returns a list of issues in which every issue has a description and the reason it was flagged, such as "CLAUDE.md adherence" or "bug".